**Q: I want an instruction in the daily-brief quickstart that applies only until a certain day. I believe I can date it and the agent stops applying it without my removing it. Right?**

Yes. The preferences file of the daily-brief quickstart in anthropics/claude-quickstarts has a part called Temporary rules for this purpose. A temporary rule takes the form `until <date>: <rule>`, and the agent drops the rule after its date. The template contains no active rule and shows the format with a sample date:

```markdown
## Temporary rules

- None. (Format: `until 2026-10-01: <rule>`. The agent drops a rule after its date.)
```

The agent is a scheduled Claude Managed Agents agent that posts a weekday Slack brief and reads this file at the start of every run.